**Q: I've found the click and tab overrides for the browser toolset. What about typing, scrolling, forms, uploads and running JavaScript? Are those configurable too?**

Yes. In the Claude API beta Messages endpoint (POST `/v1/messages`), the `configs` object of `browser_toolset_20260801` accepts overrides for these members as well:

- Scrolling and waiting: `scroll`, `scroll_to`, `wait`
- Keyboard: `key`, `hold_key`, `type`
- Forms and files: `form_input`, `file_upload`
- Scripting: `javascript_exec`

Watch the two uses of `type`. At the top level of the entry, `type` is the string `"browser_toolset_20260801"`. Inside `configs`, `type` is a member name whose value is a `BetaBrowserTypeConfig` or null. Every one of these keys is optional, and a member's defaults apply when its key is left out.